**When a Claude API response should be thrown away whole**

An application normally runs the tool calls in a response and appends the response to its conversation history. One case in structured outputs (schema-constrained JSON or strict tool input) requires skipping both actions: the response failed to match its schema. Leave its tool calls unexecuted and keep it out of the history. On models later than Claude 5.5, the signal for beginning recovery this way is the stop reason `schema_enforcement_failed`.